**A staging login server on plain HTTP**

Dmitri set up a quick staging authorization server on another machine without a certificate. When he tests company sign-in against it with the MCP Inspector, the token request is refused, although the same setup worked on his laptop's loopback address.

He has met the transport rules of the Inspector's enterprise-managed authorization (`oauth.enterpriseManaged`), the mode that signs a user in at the enterprise identity provider and turns that sign-in into a token for the MCP server. Every enterprise-managed token request is refused unless its token endpoint is `https`. The exception is a loopback host, which may use `http`, and that explains the laptop result.

Dmitri needs to serve the staging token endpoint over `https`. He should also check redirects, because these requests follow a redirect only when it stays on the token endpoint's own origin.